Consider a tool whose Zod schema is satisfied even though the token limit ended the turn before its arguments were finished. Validation reports success, yet the data is incomplete. With the Claude beta tool runner streaming in TypeScript, the giveaway is found on the message and not in the schema, and on `@anthropic-ai/sdk` versions below 0.121.0 the tool executes anyway if nothing halts the loop. Whenever a turn contains a `tool_use` block, the program should read `stop_reason` and stop when it is `max_tokens`.